`"$ref": "#"` is a JSON Schema reference to the root schema. With structured outputs on Claude 5.5 and earlier models, including Claude Mythos Preview, the API accepts this reference when it appears outside `$defs` and `definitions`. Acceptance doesn't make it work: Claude can't nest a value at that position on these models. The output holds an empty or invalid value there, and no error is returned.